A controller reviewing the close package asks why a prepaid expense account moved from its opening figure to its closing figure. The senior accountant needs a schedule that shows the movement step by step and proves each piece against the books.

That schedule is a roll-forward, and the `roll-forward` skill in the Fund Admin plugin for Claude builds one for a balance-sheet account. It follows a fixed structure: beginning balance plus activity less reversals equals ending balance. Each of those components is tied to the general ledger (GL), so the controller can see that the opening figure, the activity, the reversals and the closing figure all trace to recorded amounts. Fund Admin lists month-end close packages among the uses for `roll-forward`, which is where the senior accountant needs it.